# How to read the telemetry and log signals added in Claude Code 2.1.274

Claude Code emits OpenTelemetry (OTel) trace spans and events, and the Claude apps gateway writes logs and carries client telemetry. These steps use what version 2.1.274 added.

1. **Find the effort of a request in a trace.** Read the `effort` attribute on the `claude_code.llm_request` span. It matches the attribute on the `api_request` event.

2. **See how managed settings were resolved.** Look for the new `claude_code.managed_settings_resolved` event, which reports managed-settings sources and policy helper state. To include redacted settings and digests, set:

   ```bash
   export OTEL_LOG_MANAGED_SETTINGS=1
   ```

3. **Link a response to its request.** When raw API bodies are logged with `OTEL_LOG_RAW_API_BODIES=file:<dir>`, use the new `index.jsonl` file and the `request_body_id` and `message.id` event attributes. They tie each response to its request file and its transcript message.

4. **Identify the subject in gateway telemetry.** Telemetry that Claude Desktop and Cowork send through a Claude apps gateway now includes `enduser.sub`, the identity provider (IdP) subject.

5. **Watch gateway capacity.** A gateway replica sends no more than 256 requests upstream at once. Check the startup log line that shows the limit, and watch for the warning raised when a replica holds more open requests than that.

6. **Account for the lighter spend-limit check.** The gateway's spend-limit check dropped from four database round trips to one in this release, so fewer of those checks time out when the gateway is busy.